Client assertion is the term for the short-lived JWT that an identity provider issues to your back end for signing in with Claude (beta). The back end sends it to prove that a request to `auth.claude.com` comes from your app. Anyone who intercepts one can use it until it expires. Keep its lifetime short, and within the issuer's maximum lifetime, which is 1 hour by default.